**Getting session activity into your own collector**

An organization that wants a record of session activity in its own systems, for example to keep an audit trail, can have Claude Desktop on third-party (3P) deliver that activity to its own OpenTelemetry collector. Whatever the organization decides about the crash reports and product analytics that go to Anthropic, the collector path works separately from them. The feature that does this is the app's OpenTelemetry export, and it has to be set up before any data flows.